**Q: If Claude Desktop says "Ask your admin to check Claude’s installation", that means files are missing from the SSH host, right?**

No, missing programs produce a different card, `Ask your admin to set up Claude on <host>`. On a device with `sshHostProgramsPreinstalled` on, `Ask your admin to check Claude’s installation on <host>` means Claude is installed but failed its startup check. Possible causes include these:

* A file, or one of its parent folders, falls short of the conditions for the installed files.
* The SSH user is unable to run the file.
* The build targets a different processor or C library.
* An application allowlist on the host hasn't trusted the file yet.
* The version that Claude Code reports doesn't match its file's name.

The device's `ssh.log` gives the path and the reason.